**What's "multiphase sequencing"? I saw the term in the Claude API orchestration mode example and can't tell whether it's one tool call or several.**

Several. In the description of `Workflow`, the tool that runs subtasks as parallel agents in Anthropic's example, it means treating understand, design, implement and review as separate workflow calls, with the results of each phase read before the next one begins. It's one of three quality patterns listed there. Adversarial verification sends in a second wave of agents to check the first wave's findings against the original material. A completeness critic is a single agent whose job is to hunt for whatever the other agents missed.